**Finding the append-only version of an edit**

Developers who need the append-only replacement for an edit their Claude API client makes, or a walk through the three-step check, have one published place to look. The topic is preserved thinking, which invalidates `thinking` blocks after earlier content is changed on models such as Claude Fable 5.1, Claude Mythos 5.1 and Sonnet 5.5+. Open the guide on migrating from Claude Fable 5 to Claude Fable 5.1 and go to Breaking change 3.